**A customer's access token in linked billing**

A customer's access token works only for the connection that issued it. In linked billing (Claude Platform OAuth, beta), a connection is the record tying a customer's Claude organization to one of your user profiles. After that connection ends, a Claude API request carrying its token can get 403 `user_profile_billing_not_authorized` or `401 authentication_error`. Linking again doesn't revive the old token, even though the connection status reads `connected`. Use the access token of the new connection.